A per-message `output_config` lets a developer change the effort level partway through a conversation with Claude Fable 5.2, Claude Mythos 5.2 or Claude Opus 5.6. Effort is the parameter that sets how many tokens Claude spends responding. The benefit of making the change this way is that the prompt cache is preserved. The capability, known as per-message effort, is available on the platforms that support it, so platform support should be checked before relying on it.